**The `sessionStore` / `session_store` adapter**

`sessionStore` in TypeScript, or `session_store` in Python, is an adapter attached to the Claude Agent SDK so that it mirrors session transcripts to your own backend. With transcripts in that backend, another host can resume a session it did not create. One condition applies: the key used to look up a session in the store derives from the working directory. The resuming run must therefore use a `cwd` that matches the original run's.